While testing by hand, a developer of a public aquarium's visitor chatbot copied a long value out of a terminal window and pasted it into a second request. The terminal had wrapped the line, and the last characters were left behind.

That value was a fallback credit token. Fallback credit is a Claude Platform beta (header `fallback-credit-2026-07-01`, with `claude-opus-5-6` among the supported models) that lets a refused request move to another model without a second charge for caching the conversation. The API rejected the shortened token with a 400 `invalid_request_error`:

```text
fallback_credit_token: invalid or malformed
```

The message appears whenever the token was altered or cut off. Passing the value straight from the refusal into the retry in code keeps it exactly as received, and that is the first fix. If the intact value is gone, or more than 5 minutes have passed, the developer retries with no token.